**Parsing a page of Message Batches**

Code that reads a page of batches from the Claude API's `GET /v1/messages/batches` has to handle one array, two nullable strings and one boolean. The array of `MessageBatch` objects is found under `data`. The two IDs that mark the start and end of that array are `first_id` and `last_id`, and either can be null. The true-or-false flag about further results is `has_more`. Together these four fields make up the List Message Batches response.